`max_uses` keeps counting across requests that belong to one turn. For the advisor tool (Claude Messages API, beta), where an executor model consults an advisor model, a request continues the turn if it resumes after `pause_turn` or if its last message holds only `tool_result` blocks; earlier advisor calls in that turn still count. A resumption token, part of Resumable Messages (beta), is the exception. Resume that way and the cap applies to each request, so the turn's total can exceed `max_uses`.